**Our server sends a push approval to my phone at login, and I'm slow to find my phone. If I set `ConnectTimeout` really high, will Claude Desktop wait for me?**

Not beyond 75 seconds. When the remote machine itself waits at login for an approval on your phone, a Claude Desktop SSH connection gives you at most 75 seconds to approve, however high you set `ConnectTimeout` in `~/.ssh/config`.

An approval requested by a jump host, the machine between your computer and the remote one, is a different case. There you do account for the wait in `ConnectTimeout`: use more than 90 seconds and add the time that the jump host waits for you.